**Q: Writing onboarding notes for my team. What's an accurate one-paragraph definition of an API key on Claude Platform?**

An API key on Claude Platform is a secret that you create and then send along with every request. It comes in two kinds, and each name describes the key's main job. The Developer API key works with the APIs that call Claude, such as Messages, Files, and Managed Agents. The Admin API key works with the APIs that manage and report on an organization, such as the Admin API and the Compliance API.

One caution deserves a line in your notes: an Admin API key can't call Claude. It also helps to mention that the Claude Console shortens "Developer API key" to "API key."